The security best practices for a Kotlin client of the Model Context Protocol (MCP) cover what the client receives and what it lets tools do. The client should validate all external responses, so that unexpected or unsafe data is not used. It should also be cautious with permissions and with trust boundaries whenever it uses tools offered by an MCP server.